`.env.event` is the file in the Agent Battle workshop directory (anthropics/cwc-workshops) that supplies `EVENT_URL`, `LEADERBOARD_KEY` and `MC_SEED`. The `setup.sh` script reads it automatically, so the `/cwc-setup` command tells Claude not to block on these three variables. The command inspects the file with this line:

```bash
[ -f .env.event ] && grep EVENT_URL .env.event || echo "NO .env.event"
```

An empty `EVENT_URL` makes setup run in SOLO mode, meaning a local event server plus one quick-tunnel, which is the correct mode for at-home practice.